**Questions about remembered permission modes in Claude Code: desktop app and VS Code**

*Where do I pick a permission mode in the Claude desktop app?* In the Code tab, the selector is in the row under the prompt box, or under **Permission mode** in the **+** menu if you see it there. Cowork's modes are separate. A missing or grayed-out Auto points to the model, Desktop version, or organization settings.

*Does Desktop remember my pick?* In a local session it remembers it per folder, apart from Plan, which covers that session only. The remembered mode beats a `defaultMode` in the project's `.claude/` settings. Desktop shares the CLI's settings files and applies `permissions.defaultMode` to new local sessions, so a value from `~/.claude/settings.json` or managed settings can still take effect. Check the mode before your first message.

*Does the VS Code extension behave the same way?* Its order differs. `claudeCode.initialPermissionMode` comes first. Next is your last mode-indicator pick if it was Manual, Accept edits, or Auto, then `permissions.defaultMode` from managed settings or `~/.claude/settings.json`, then the built-in default for your plan, provider, and organization settings. Plan and Bypass permissions picks last one conversation.

*Did VS Code always apply `permissions.defaultMode`?* Before Claude Code v2.1.283 it did so only on Pro, Max, Ultra, and Team plans in sessions that fetch feature flags.

*What unlocks Bypass permissions in Desktop?* On Pro, Max, and Ultra plans, it is the **Allow bypass permissions mode** toggle in Desktop settings. Organization policy controls it on Team and Enterprise plans.